A scrum master reviewing a tool design asks what should happen to unfinished tickets when a work cycle ends, and what happens if the cycle is cancelled outright. The build plan for Canopy, a JIRA-like app specified in `prompts/canopy/BUILD_PLAN.md` of Anthropic's archived riv2025-long-horizon-coding-agent-demo repository, answers both through its sprint lifecycle.

In that plan, a sprint is created with a name, a goal and optional dates, all of which can be edited later. Starting the sprint activates it and sets its start date. Completing it moves incomplete issues either to the backlog, the list of unscheduled work, or to the next sprint, and the sprint's velocity is calculated automatically at that point. Deleting a sprint behaves differently: every issue in it moves to the backlog. So finishing a cycle offers two destinations for leftover work, while deleting one offers only the backlog.